# Questions and answers: keeping Inference hooks tool rules current

Inference hooks let a Claude Enterprise organization's AI security server allow or deny signed requests called frames. These questions concern tool call frames, which list the tool calls Claude produces.

**A tool on our MCP server arrived as shown below. Will it always look like this?**

```json
{
  "type": "tool_use",
  "id": "toolu_01GhIjKlMnOpQrStUvWxYzAb",
  "tool_name": "crm_search",
  "input": {"query": "accounts renewing in Q4"},
  "tool_info": {
    "type": "third_party",
    "toolset_name": "crm",
    "origin": "https://mcp.crm.example.com",
    "verified_origin": true
  }
}
```

Not necessarily. The protocol defines the fields, while the values a given tool arrives with are left open. The `tool_name`, the keys inside `input`, and the contents of `tool_info` (the object describing who runs or provides the tool) can differ between Claude products, differ between conversations, and change over time.

**Is it enough to scan `input.query` for sensitive content?**

Scan the whole of `input`. That approach works however the tool is labeled and doesn't depend on a key keeping its name.

**What about a tool name that none of our rules mention?**

Unfamiliar names are to be expected. Decide in advance which verdict unmatched calls receive.

**And a `tool_info.type` we've never seen?**

Values beyond `"platform"`, `"application"`, `"third_party"` and `"client"` might appear. Reply with a verdict and not an error, and write the parser so that it needs no other `tool_info` field in that case.

**Can we deny only the unfamiliar call and let its neighbors run?**

No. The frame gets a single verdict that covers all the calls it lists, so the default for unmatched calls can affect the others in that frame.

**How do we notice drift?**

Record the `tool_name` and `tool_info` values your server receives, and review them against your rules regularly.